**I'm writing the on-call runbook for our Enterprise Frontier Safeguards bucket. What signal should tell us it has stopped working, and what's step one?**

Monitor the bucket itself. With Enterprise Frontier Safeguards (EFS, in beta) customer-owned storage, Sealed Safety Data arrives as objects under `slab/`, so watch for new objects there. Don't count on an email or on the bucket's status to warn you; the status can look fine after the bucket has failed.

Once you spot a failure, restore the bucket as soon as you can and tell your Anthropic account team promptly. Speed matters: Anthropic retries failed writes, but you can lose that data unless the bucket is restored within about 46 hours of the request, with each workspace kept on it.